A developer at a regional airline is puzzled by an error that mentions an encryption key, since nobody has switched one on yet; the company has only been approved for it. Adding a repository to Claude's Slack configuration fails, while removing one works.

The Claude Tag API (beta, Claude Enterprise only) distinguishes two cases around a customer-managed encryption key (CMEK). An organization approved for CMEK, or with a setup in which Anthropic cannot rule out such a key, gets `400` `cmek_not_ruled_out` when adding to a Claude Tag Bundle and may send requests that only remove.

An organization that uses CMEK faces more. Adds return `403` `compliance_configuration_restricted`, `400` `cmek_operation_unsupported` or `400` `cmek_not_ruled_out`, and remove-only requests can return `403`. A restricted compliance configuration, such as zero data retention, would override both cases. The airline's Anthropic account team can confirm what it may change.